**I handle first-line questions for our platform team. When Refresh fails to link a Claude Platform organization, in which cases can I reasonably tell people to wait and retry?**

In one case. Anthropic's Verification Portal has two messages for a **Refresh** on a linked cloud account that doesn't link a Claude Platform organization, and waiting is the remedy for just this one: “No Claude Platform organization was found for this account”. Even then, the advice to click **Refresh** again in a few minutes holds when the organization was created recently, so ask about that first.

For the other message, “The Claude Platform organization on this account is already managed under another Verification Portal profile”, direct people to sign in as an admin of that organization or to contact Anthropic support.